**Q: Added the TXT record for Claude SSO. Still Pending. How long does this take, and does Refresh do anything?**

Give the DNS change 10 minutes to propagate first, and keep in mind that global propagation can take 24-48 hours. While the domain shows "Pending," the "Refresh" button makes Claude re-check your DNS. It only re-checks, though: the status won't change to Verified until the published TXT record matches the expected value exactly. You're done when a green "Verified" badge appears, at which point you can close the instructions page. This is the domain verification step of single sign-on setup for Claude Team plans, Enterprise plans and Claude Console organizations.